A virtual conference platform lets attendees hop between sessions. An attendee watching the keynote clicks a workshop in the schedule and is told she can't enter because something else is already running. The platform's developer needs switching to work.

The sessions are embedded with the Zoom Meeting SDK for Web, and the message is "Another meeting running" (Error 3005). As the troubleshooting guide in the Zoom plugin for Claude explains, the user can't join the new meeting because she is already in another SDK meeting instance, here the keynote. The fix is to leave the current meeting first and join the new one afterward:

```javascript
// Leave current meeting first
ZoomMtg.leaveMeeting({});
// Then join new meeting
```

The developer changes the schedule's click handler so that it calls `ZoomMtg.leaveMeeting({})` before it starts the join for the workshop.